# Design note: PowerShell and the Claude Code background service on Windows

**Goal.** Background sessions in Claude Code are hosted by a process called the background service. On Windows, Claude Code launches that service through PowerShell so that it survives when the user closes the terminal.

**Order of preference.** From v2.1.212, the launch method depends on what can run on the machine:

1. PowerShell 7, when it is installed.
2. Windows PowerShell 5.1 otherwise.
3. A direct start of the service, when neither PowerShell can run.

**Consequence for locked-down machines.** `EUNKNOWN` is the error that surfaces when Windows refuses to start a program with an unnamed error code. Because of the direct start, a policy that blocks only PowerShell does not cause `EUNKNOWN`.

**Cost of the fallback.** A service that stops when the terminal closes is the sign that Claude Code started it without PowerShell. Two remedies let it outlive the terminal: install PowerShell 7, or ask an administrator to unblock PowerShell.

**Earlier behavior.** Before v2.1.212, Claude Code used Windows PowerShell 5.1 and nothing else. Any machine where Group Policy blocked PowerShell 5.1 failed, even with PowerShell 7 installed, and showed:

```text
Couldn't start the session — EUNKNOWN: unknown error, uv_spawn
```

The wording `Couldn't start the session` is the cue to upgrade to v2.1.212 or later. A user who remains on an earlier version can start the service by hand in a separate terminal and then start the background session again:

```sh
claude daemon run
```

That command runs the background service in the terminal's foreground, so the service lasts only while that terminal stays open.